**Self-check quiz: proving an Access Transparency event is in the log**

These questions concern inclusion proofs from the transparency log, the beta, append-only signed record of Access Transparency events that you read through the Compliance API.

**1. You have an event from the Activity Feed. Which of its values identifies it to the inclusion endpoint?**
Its `transparency_log_leaf_index`, the event's position in the log, sent as `leaf_index`. Searching by activity ID is not offered, and it is not needed, because the index comes attached to the event.

**2. Write the call for an event whose index is 41.**

```bash
curl --fail-with-body -sS -G "https://api.anthropic.com/v1/compliance/transparency_log/inclusion" \
  --data-urlencode "leaf_index=41" \
  -H "x-api-key: $ANTHROPIC_COMPLIANCE_ACCESS_KEY" \
  -H "anthropic-version: 2026-10-21"
```

The Compliance API key travels in `x-api-key`.

**3. In what order does `hashes` list its entries, and what do you test them with?**
The base64 sibling hashes run bottom-up, leaf first and root last, forming the audit path. Test them with the event bytes the feed gave you.

**4. Which checkpoint does the proof verify against, and where is the tree size?**
A checkpoint is a signed commitment to every entry so far. The proof verifies against the latest one, returned in the response's `checkpoint` string, and the tree size is inside that string. The response also has `type` set to `transparency_log_inclusion_proof` and repeats your `leaf_index`.

**5. The feed served an event moments ago, yet the call returns `404`. What now?**
Wait briefly and call again, since a checkpoint covering that position is published shortly.

**6. Can the `404` tell you whether an index is merely early or was never served?**
No. Both cases look identical, and a position the feed never served may stay uncovered permanently.